A game studio's build-triage agents have run for nearly eleven months, and the credential that connects the sandboxes to the server has about 45 days left. The on-call developer wants a fresh one before the next release crunch.

In self-hosted Claude Managed Agents on Kubernetes, the environment key that the Helm charts created is renewed with two commands. Run both at least once in the key's last 60 days, from the top directory of the installed release's archive:

```bash
helm upgrade cma-server kubernetes/server/chart --namespace cma-server -f cma-server-values.yaml --wait
kubectl -n cma rollout restart deployment/cma-dispatcher
```

The first command stores a new key in the Secret when the current one expires within 60 days. The second restarts the dispatcher, the component that polls the server for work, so that it reads the new key. At 45 days out, the studio is inside the window.